**`resumption_token_invalid` (HTTP 400)**

`resumption_token_invalid` is an error code that the beta Claude Messages API returns with HTTP status 400 in `error.details.error_code`. It refers to `resumption.token`, the token that comes from a paused response, and means the value sent is malformed or was not issued by Anthropic. Send the token from the paused response, unchanged.